**Three review cadences compared**

Anthropic's product-management plugin includes a metrics-review skill that describes three recurring meetings. They rest on a metrics hierarchy with a North Star metric at the top and L1 metrics, the indicators of product health, beneath it. OKRs are Objectives and Key Results.

| | Weekly Metrics Check | Monthly Metrics Review | Quarterly Business Review |
|---|---|---|---|
| Duration | 15-30 minutes | 30-60 minutes | 60-90 minutes |
| Attendees | Product manager, maybe engineering lead | Product team, key stakeholders | Product, engineering, design, leadership |
| Purpose | Catch issues quickly, monitor experiments, stay in touch with product health | Deeper analysis of trends, progress against goals, strategic implications | Strategic assessment of product performance, goal-setting for next quarter |

The agendas widen with the interval. Each week, the check looks at the North Star metric's current value and week-over-week change, notable L1 movements, active experiments with their statistical significance, anomalies and triggered alerts. The monthly session goes through the full L1 scorecard with month-over-month trends, progress against quarterly OKR targets, cohort analysis, feature adoption and segment analysis. At the quarterly review, attendees score the quarter's OKRs, study trends for all L1 metrics, make year-over-year comparisons, consider competitive context and discuss what worked and what did not.

Each meeting ends in a different action. After the weekly check, the team investigates if something looks off and otherwise notes it and moves on. The monthly review identifies 1-3 areas to investigate or invest in, and priorities are updated if the metrics reveal new information. The quarterly review sets OKRs for the next quarter and adjusts product strategy according to what the data shows.